**Q: I assumed Claude 3 Opus and Claude 3 Sonnet behaved the same way when a tool call lacked some needed information. Was that wrong?**

They were described as behaving differently. According to an evaluation answer in the Claude Cookbook "Retrieval augmented generation" guide (July 2, 2024), Claude 3 Opus was more likely to ask for clarification when information for a tool call was missing. Claude 3 Sonnet was more likely to infer the missing information or fill it in on its own.

Both statements describe tendencies ("more likely"), so neither model was said to act that way every time. The comparison was also written for the older Claude 3 models and covers only Claude 3 Opus and Claude 3 Sonnet, so it does not tell you how later models behave.